One bucket close to the office seemed like enough to a logistics-tracking vendor whose shippers' Claude requests go to the Global endpoint and the EU multi-region endpoint. The bucket is meant for retained prompts and responses.

Under Enterprise Frontier Safeguards (EFS), in beta (Preview) on Claude models on Google Cloud (Google managed), bucket locations are fixed. A region is a group of endpoints, and each region in use needs a bucket of its own:

| Region | Endpoints | Bucket location |
| --- | --- | --- |
| `us` | US multi-region | `us-west3` |
| `eu` | EU multi-region | `europe-west4` |
| `global` | Global | `us-east4` |

The vendor therefore creates two buckets, one in `us-east4` for `global` and one in `europe-west4` for `eu`. Using a regional endpoint means asking the Anthropic account team first. Batch prediction is not covered by EFS.